Months into a negotiation, a contracts lawyer in private practice needs to recall when the engagement began and what set it off. With the commercial-legal plugin from anthropics/claude-for-legal, she opens the matter's `history.md`, which the matter-workspace skill defines as an append-only event log with the most recent entry at the top. The skill seeds the log with one dated entry when the matter is created:

```markdown
## [YYYY-MM-DD] — Matter opened

Intake completed. Slug: `[slug]`. Status: active.
```

This entry notes that intake was completed, gives the slug (the matter's short name) and shows the status as active. It also carries any initial context worth preserving beyond `matter.md`, the matter's summary file. The template's example is "Opened in response to inbound MSA draft from [counterparty]." Because newer entries go above, she finds the opening entry at the bottom.